Prompt review is one of the steps in migrating Claude API code from Claude Haiku 3.5 or Claude Haiku 3 to Claude Haiku 5.5. It is needed because of two traits shared by Claude 4 and later models: their communication style is more concise and direct, and they need explicit direction. Anthropic's guides titled "Prompting Claude Haiku 5.5" and "Prompting best practices" are the references to check existing prompts against.